**Q: I've used AI tools for a good while, and I've always assumed that since the answer comes out word by word, the model is only ever thinking about a single word. Does that hold for Claude?**

No, that assumption mixes up two separate things. An AI model like Claude does write its response one word at a time, so you are right about how the text is produced. It does not think one word at a time, though. The word-by-word output is the product of a prediction process, and the mechanism behind that process is much more complex than you'd expect. Claude Academy covers this distinction in its 5-minute video "What happens when you talk to AI?"